**Q: My team doesn't care much about sharp video in our Zoom web Meeting SDK app. SharedArrayBuffer only affects resolution, so we can skip it, can't we?**

Resolution is only one of the things it affects. The zoom-meeting-sdk-web skill, part of the partner-built Zoom plugin in Anthropic's knowledge-work-plugins repository, calls SharedArrayBuffer critical for HD in the Zoom Meeting SDK for Web, and it lists four advanced features that SharedArrayBuffer enables:

- 720p/1080p video
- Gallery view
- Virtual backgrounds
- Background noise suppression

If your app wants gallery view, virtual backgrounds or noise suppression, SharedArrayBuffer matters even when HD video does not. It is turned on by serving two HTTP headers, `Cross-Origin-Opener-Policy: same-origin` and `Cross-Origin-Embedder-Policy: require-corp`.